Middleware for client-side fallback ships in the Claude SDKs, where it carries out the SDK form of fallback, meaning another model takes over a refused request. The middleware is not identical across languages. Its names and options are listed for each SDK, and the same reference gives its retry rules and explains how it differs from one language to another. A developer looks up the entry for the SDK that the project uses.